**Are `format` and `const` just hints in the description?**

*I noticed the Claude PHP SDK turns `maxLength` into description text, so I concluded that every `#[Constrained]` option is advisory. That includes `format` and `const`, right?*

Those two are different. `format` and `const` stay in the structured outputs schema that the SDK sends, so the Claude API enforces them. An email property looks like this:

```php
class Contact implements StructuredOutputModel
{
    use StructuredOutputModelTrait;

    #[Constrained(format: 'email')]
    public string $email;
}
```

The behavior you noticed applies to five arguments: `minimum`, `maximum`, `multipleOf`, `minLength` and `maxLength`. The SDK removes those from the sent schema and appends them to the description, and it also validates the response against them. Alongside `format` and `const`, the API-enforced group includes `description`, `itemClass` and `minItems` (0 or 1 only).